For a year, a coffee roaster's wholesale bot has answered cafés with plain request-and-reply calls, using uploaded price sheets and an MCP server that fronts the inventory system. Now the developer is rebuilding it as a longer-running agent and fears rewriting both integrations.

On Claude Models on Google Cloud (Anthropic managed), the Claude API operated by Anthropic and accessed through a Google Cloud project, both pieces can come along. The Files API and the MCP connector are Messages API features that also work with Claude Managed Agents. The MCP connector is in beta, and so are its client-side MCP helpers; the Files API has no beta label.

The developer shouldn't generalize from these two, since only some Messages API features carry over to Claude Managed Agents. For anything else the bot relies on, the **Availability** section of that feature's page gives the details.